**Which stop reasons mean an agent still has work to do?**

*Building an agent on the Claude API. When should the loop keep going?*

Two values of the response's `stop_reason` field tell you that the work is unfinished, and they ask for different things.

With `tool_use`, Claude wants to call a tool. Your application executes that tool and then continues the conversation.

With `pause_turn`, the model has paused and can be resumed. This value belongs to agentic flows.

Compare those with `end_turn`, which signals that Claude finished its response naturally. A loop that exits on every response regardless of `stop_reason` would leave requested tool calls unexecuted and paused turns unresumed, so branch on the field before deciding to stop.